**Removing a Plugin for good, whoever owns it**

A Plugin owned by a member who has since left the organization can still be removed through the Claude platform's API, as can one owned by a current member or by the organization. Removal is permanent and takes all of the Plugin's versions with it, matching what happens when an administrator performs the deletion in claude.ai. The call is `DELETE /v1/organizations/plugins/{plugin_id}`, the Delete Plugin endpoint of the beta organization Plugins API.